**Bolna and its connector for Claude**

Bolna is a voice AI platform for building and running phone-calling agents. The Claude marketplace lists a connector named bolna, which links Claude to a user's Bolna account. Its stated purpose is to let people manage Bolna voice AI agents and review call history and transcripts from Claude.

*What Claude can do through it.* With the bolna connector, Claude can list a user's agents and inspect how each one is configured. It can go through call history and read full transcripts, view call batches, and check account info along with the wallet balance. Claude can also create agents or update existing ones.

*Where it stops.* Four actions lie outside the connector's reach. It cannot place calls, start batches, purchase phone numbers, or spend balance. Several of these limits sit right beside something the connector does allow. Claude can view a call batch but cannot start one. It can report the wallet balance but cannot spend from it. It can read the transcript of a call but cannot place a call itself.

*Access.* A Bolna account is required. Users sign in with that account via OAuth, the sign-in method that the connector's marketplace listing specifies.